`compose-sandbox` is the name that the self-hosted Claude Managed Agents Docker Compose stack gives its environment. Creating a session with `ant beta:sessions create` takes the environment's ID through `--environment-id`, so look the ID up by name with the `ant` CLI pointed at your server:

```bash
ENVIRONMENT_ID=$(ant beta:environments list --format raw \
  --transform 'data.#(name=="compose-sandbox").id' --raw-output)
```

The shell variable `ENVIRONMENT_ID` then holds the ID.